A biotech analyst notices that one agent cites different websites than another, and he asks the operations team how each one's searching is set up. They can read it from the Anthropic Terraform provider (public beta), whose `anthropic_beta_agents` data source lists Claude Managed Agents. Each agent's search tool settings appear under:

```
items.tools.agent_toolset_20260401.configs.web_search
```

The block has five attributes, all read-only. `allowed_domains` and `blocked_domains` are each a List of String. `enabled` is a Boolean. `permission_policy` is a nested block holding the permission policy for tool execution, and `user_location` is a nested block holding the approximate user location for search result localization. Comparing these five values across the returned `items` shows how the two agents' `web_search` configurations differ.